**In what order does a definitions-based Claude moderation prompt present things?**

The task comes first, in this sentence: "Determine whether the following message warrants moderation, based on the unsafe categories outlined below." Next is the user's text, wrapped in `<message>` tags. Under the heading "Unsafe Categories and Their Definitions:", `<categories>` tags enclose entries written as `category: definition`. A reminder follows ("It's important that you remember all unsafe categories and their definitions."), and the JSON response format closes the prompt. This sequence belongs to `moderate_message_with_definitions`, Anthropic's Python content moderation example for the Claude API.